# Comparing frontmatter fields: Claude Code skills, subagents and output styles

Frontmatter is the YAML block at the top of a Claude Code configuration file. Because the accepted fields differ by file type, copying a block from one type to another needs care.

**Common to all three types:** `name` and `description`.

**Output styles (`output-styles/*.md`)** add two more fields, `keep-coding-instructions` and `force-for-plugin`.

**Shared by skills and subagents:** `model`, `effort`, `background` and `hooks`.

**Remaining skill fields (`skills/<name>/SKILL.md`):** `when_to_use`, `argument-hint`, `arguments`, `disable-model-invocation`, `user-invocable`, `allowed-tools`, `disallowed-tools`, `context`, `agent`, `paths`, `shell`, `metadata`, `license` and `compatibility`.

**Remaining subagent fields (`agents/*.md`):** `tools`, `disallowedTools`, `permissionMode`, `maxTurns`, `autoCompactWindow`, `skills`, `mcpServers`, `memory`, `isolation`, `color`, `initialPrompt`, `omitClaudeMd` and `experimental`.

Spelling is the easiest thing to get wrong. Multi-word subagent fields are camelCase. Multi-word skill fields are hyphenated, with `when_to_use` as the one written with underscores. The tool-related fields show the contrast:

| File type | Tool-related fields |
| - | - |
| Skill | `allowed-tools`, `disallowed-tools` |
| Subagent | `tools`, `disallowedTools` |

The names `agent` and `skills` also cross over: `agent` is a skill field, and `skills` is a subagent field.

Two exceptions narrow these lists. A command file in `commands/*.md` follows the skill list but accepts neither `name` nor `paths`. A subagent delivered through a plugin honors only some of the subagent fields.